The timeline minimap is a part of the session viewer for Claude Managed Agents (beta) in the Claude Console. It gives a zoomable overview of a session's activity over time. In multiagent sessions, each thread gets a lane of its own. The minimap also serves for navigation: selecting a lane displays that thread, while selecting a mark jumps to the event that the mark stands for.